**`InvalidClientTokenId` on an AWS SigV4 connector**

`InvalidClientTokenId` is an example of the token error AWS returns when the session token on a Claude Tag **AWS SigV4** custom connector has been dropped or has expired. The session token is the optional value used with temporary AWS STS credentials. This failure is separate from `SignatureDoesNotMatch`. To fix it, rotate all three fields: access key ID, secret access key, and session token.